**What you can set on a Slack workspace in Claude Tag**

Whether Claude is on, its instructions, the model that new sessions start on, the environment that sessions run in, and the guest policy can all be set for a Slack workspace with the beta Claude Tag API on a Claude Enterprise plan. The request is `POST /slack_workspaces/{id}`, and the workspace's channels inherit the values. Workspaces accept the same settings as channels with a single exception, the one that decides when Claude replies: `reply_mode`.